**Will this pod's Entra token be too long-lived for Anthropic?**

The answer takes one decode and one subtraction. Fetch the Entra token from the AKS (Azure Kubernetes Service) pod, decode it, and compute `exp` minus `iat`. Suppose the result is 9,000 seconds and the federation issuer came from the **Microsoft Entra** tile in the Claude Console. That is past the 7,500 seconds the tile sets, so the exchange for a Claude API access token returns `401` `authentication_error` (`Authentication failed`) with no further detail. The fix, which also lengthens the time a leaked token stays usable, is a matching `max_jwt_lifetime_seconds`, edited under Workload identity on the **Issuers** tab.